**Troubleshooting: the C# client ignores my `ant auth login` profile**

*Symptom.* A developer has signed in with `ant auth login`, yet a .NET program built on the Anthropic C# SDK (the `Anthropic` package, added with `dotnet add package Anthropic`) does not use the saved profile. The client is created like this:

```csharp
using Anthropic;

AnthropicClient client = new() {
    ApiKey = Environment.GetEnvironmentVariable("MY_API_KEY")
};
```

*Cause.* The act of assigning `ApiKey` is what matters, whatever the value. Once the property is set, `AnthropicClient` no longer reads an `ant auth login` profile, and that remains true when the assigned value is null. If `MY_API_KEY` is undefined on this machine, the code assigns null and the profile is still skipped.

*Fix for local development.* Remove the initializer and let the client resolve credentials itself:

```csharp
AnthropicClient client = new();
```

This default form draws on `ANTHROPIC_API_KEY`, `ANTHROPIC_AUTH_TOKEN`, or the login profile. It is the preferred setup on a developer machine, and it keeps keys out of the code.

*Fix when one particular key is required.* An explicit `ApiKey` is intended only for programs that must inject a specific key. Read the key from outside the code and stop with a clear error when it is missing:

```csharp
AnthropicClient client = new() {
    ApiKey = Environment.GetEnvironmentVariable("MY_API_KEY") ?? throw new Exception("MY_API_KEY is not set")
};
```

The `?? throw` clause prevents a null from reaching the property unnoticed. A key written as a string literal is never the right value here.